Overriding a default value in the Anthropic PHP SDK for the Claude API requires spelling out which parameter is being changed. Passing the value by position does not meet the rule, since the library requires that parameters with defaults be identified by name. For example, the client below labels both `requestOptions` and `maxRetries`:

```php
$client = new Client(requestOptions: RequestOptions::with(maxRetries: 0));
```

The PHP feature at work here is named parameters, which the SDK uses for its optional arguments.